A news aggregator keeps production and staging in two separate SPIRE trust domains. Production already reaches the Claude API, so a developer added a rule for staging under the existing registration and wonders whether that is enough.

It isn't the right arrangement. Every SPIRE trust domain has its own signing keys and its own OIDC Discovery Provider, the helper that publishes those keys. In Workload Identity Federation, each trust domain is therefore registered as a separate federation issuer. Staging gets its own:

```json
{
  "name": "spire-staging",
  "issuer_url": "https://oidc-discovery.staging.example.com",
  "jwks": { "type": "discovery" }
}
```

Each federation rule is then bound, through its `issuer_id` (an `fdis_...` value), to the issuer that owns the SPIFFE IDs it matches. Rules for `spiffe://staging.example.com/` identities point to the staging issuer, and rules for `spiffe://prod.example.com/` identities point to the production one.